By default the Anthropic CLI (`ant`) picks its own host for Claude API requests, and a developer can replace it either on the command line or in the environment. The environment route stops working for any request made with the `--profile <name>` flag on `ant` 2.17.0 or later, although `ant beta:worker` ignores that flag. The command-line override is `--base-url`, and the environment variable is `ANTHROPIC_BASE_URL`.